AcmeBot, the enterprise chatbot in Anthropic's role prompting example for Claude, is defined across two parts of the prompt. The system prompt carries the persona itself, the duties it performs and the tone it keeps. The user turn carries three other things: the end user's query, the rules for interaction, and guidelines for particular situations such as questions about company IP. Role prompting here means prompting Claude to act as a defined character and stay in that character.